Dmitri's MCP server for a hardware store runs on his laptop. It defers sign-in until an account tool is called (lazy authentication), and he would like to see a real Claude client connect to it without first exposing the machine to the internet.

Claude Code fits, provided it is installed and signed in, because it connects to a `localhost` server directly and needs no tunnel. From the server's project folder he adds the server and checks the connection:

```bash
claude mcp add --transport http authtest http://localhost:3000/mcp
claude mcp list
```

The list shows `authtest: http://localhost:3000/mcp (HTTP) - ✔ Connected` with no sign-in, since connecting and listing tools never reach the gate that refuses protected calls. The URL is an example value that he replaces with his own. When testing is over, he cleans up:

```bash
claude mcp remove authtest
```